`OTEL_RESOURCE_INCLUDE_HOST` (Claude Code v2.1.326 or later) adds the OpenTelemetry attributes `host.name` and `host.id`, and where you set it depends on what started the session. A local session started by the desktop app gets some variables from your shell profile but not this one, so use managed or user settings. A Desktop SSH session needs it set on the remote machine. In a cloud session in an Anthropic-hosted environment, the attributes aren't added.